No edit can add a scope to an existing Compliance Access Key, which shapes how a Claude Compliance API integration leaves the retired `read:compliance_org_settings` scope. The old key is deleted last. Before that, a replacement key is created and the integration is switched over to it. Some integrations can skip all three steps, because their keys already hold the scope that the replacement would need: `read:compliance_org_data`.